**Manifest `name` in Claude Code plugin conflicts**

The `name` in a plugin's manifest is the value that Claude Code's name-conflict order compares in a terminal session. For example, a `--plugin-dir` plugin named `hello-plugin` replaces the installed plugin `hello@example-marketplace` when that plugin's manifest also says:

```json
"name": "hello-plugin"
```

The two plugins conflict even though the installed plugin's id begins with `hello` and not with `hello-plugin`.